**Runner timeouts do not fix a blocked event stream**

The timeouts on a Claude Code self-hosted runner are not the fix when a proxy blocks a session's event stream, the open streaming response over which Anthropic sends the session its messages. Raising them only makes you wait longer before the runner stops the session. Change how the proxy handles the stream, then start a new session and check that Claude answers. Self-hosted environments, where runners serve cloud sessions inside your network, are in public beta on Team and Enterprise plans.